**Reaching hidden menu options and changing settings by mouse**

In a short terminal window, a menu like the `/model` list may not show every option. Rest the pointer over the options and turn the mouse wheel to scroll them; this works for select and multi-select menus in Claude Code v2.1.280 or later. Changing a setting with a click on its value, and wheel-scrolling the list of settings, works in the `/config` panel starting with v2.1.271. All of these depend on fullscreen rendering, the Claude Code CLI's research preview renderer.